"Managed" status for Claude for Intune doesn't begin at installation. Claude for Intune is the version of Claude for iOS built for Enterprise plan organizations that use Microsoft Intune, and it becomes managed only once the user has installed it and then signed in with organization credentials. A restart may be required as part of this. Sign-in to Claude for Intune is with Microsoft only.